**Bedrock, Foundry and the editor tool**

*Our prototype calls the Claude API directly, but production will run on Amazon Bedrock or maybe Microsoft Foundry. Will file editing with `str_replace_based_edit_tool` survive the move?*

Yes, on either one. The text editor tool is available through the Messages API on all models, and it is stable on each of these platforms:

- Claude API
- Amazon Bedrock
- Amazon Bedrock (bedrock-runtime)
- Claude Platform on AWS
- Claude Models on Google Cloud (Anthropic managed)
- Claude Models on Google Cloud (Google managed)
- Microsoft Foundry

So your choice between AWS, Google Cloud and Microsoft does not depend on this tool. If the migration also changes which Claude model you call, match the tool version, such as `text_editor_20250728`, to that model.